**My long Claude conversations fill the context faster than the visible text explains. Does old reasoning take up space?**

It does. Thinking blocks are the parts of a Claude API response that carry Claude's reasoning from before each answer. The ones from earlier turns remain in the conversation, and they count as input. Their text is hidden by default, so they're easy to overlook when you estimate size from what users see.

The feature for reclaiming that room is thinking block clearing, which frees the context space that earlier thinking blocks occupy. Reach for it when accumulated reasoning is crowding a long conversation.